**What hooks could see after Claude Code 2.1.69**

Reacting to the moment CLAUDE.md or `.claude/rules/*.md` files enter context became possible through a new hook event called `InstructionsLoaded`. Identifying the agent behind an event relies on two added fields, `agent_type` (for subagents and `--agent`) and `agent_id` (for subagents). A status line hook command running in a `--worktree` session can get the name, path, branch and original repo directory from a field named `worktree`. Claude Code 2.1.69 is the release that made these hook additions.